Kepler's platform, which pairs Claude as a reasoning layer with deterministic verification infrastructure, is domain-agnostic by design, meaning that it is not tied to a single industry. The Kepler team nevertheless chose finance as its starting point, and did so deliberately. As Anthropic's April 30, 2026 article on the company explains, finance is one of the most demanding environments for AI: the data is dense, the terminology is overloaded, the calculations are complex, and there is zero tolerance for error.